Asked by a teammate why her Model Context Protocol (MCP) proposal is needed, Farah realizes that her whole answer is "today's models get confused without it." She wants to know how that justification will be received.

It triggers a specific question from the MCP design principle "capability over compensation." When a proposal exists primarily because current models struggle without it, the question asked is whether models will outgrow the need before the protocol can shed the added weight. The reasoning is that models improve faster than protocols evolve, so a workaround can outlive the limitation it addressed. Farah should answer this directly in her Specification Enhancement Proposal (SEP), explaining why the need is likely to last. She could also recast the idea as optional context that weaker models lean on and stronger ones ignore, which the principle regards as costing nothing.